The developer of a recipe-suggestion app keeps editing source code whenever she wants Claude API requests to go to her test server, and she once nearly shipped the test address to users.

The Anthropic Python SDK lets her change the base URL, the address of the server that requests are sent to, in two ways. One is the `base_url` argument of the `Anthropic` client:

```python
from anthropic import Anthropic

client = Anthropic(base_url="http://my.test.server.example.com:8083")
```

The other is the `ANTHROPIC_BASE_URL` environment variable, which suits her case because the code no longer holds the address. She sets the variable to `http://my.test.server.example.com:8083` on the test machine only and constructs the client as `Anthropic()` everywhere. The argument remains the fit for a script that should always talk to one particular server.